**Q: What usage data does the Claude Security plugin for Claude Code report, and can I switch that off?**

It reports usage counts and its Python minor version through Claude Code's built-in telemetry. The counts cover scans started and finished, findings by severity, patches drafted, which step failed when one does, and how often a scan is suggested after a push. You turn this off with Claude Code's own settings. Set any one of these and the counts are not sent to Anthropic:

```
DISABLE_TELEMETRY=1
DO_NOT_TRACK=1
CLAUDE_CODE_DISABLE_NONESSENTIAL_TRAFFIC=1
```